**Design note: backfilling tags on 240,000 archived support tickets**

Our archive holds 240,000 old tickets that never received a topic tag. Nobody is waiting on an individual answer, so the job goes through Claude Platform's Message Batches API (`POST /v1/messages/batches`), which accepts many Messages API requests at once and processes them asynchronously.

*Cost.* Batched requests are billed at 50% of standard prices. The reduction covers all token usage, so the estimate for this project is half of what the same requests would cost if sent one by one to the Messages API.

*Splitting.* One batch holds up to 100,000 requests or 256 MB. By count alone, 240,000 tickets need at least three batches, and we plan three of 80,000 each. The size limit has to be checked separately: long ticket threads could push a batch past 256 MB before it reaches the request limit, in which case the splitter starts a new batch earlier.

*Matching answers to tickets.* Every request carries a `custom_id`, and we build it from the ticket number. In the Anthropic Python SDK, iterating `client.messages.batches.results(message_batch.id)` yields results whose `result.custom_id` identifies the original request, which gives us the row to update.

*Retention.* Results stay available for 29 days, counted from the creation of the batch and not from its completion. The batch is therefore not our storage. A collector copies each tag into the ticket database once the batch has finished, and we record the creation date of each batch so that an uncollected one raises an alert well before day 29.